An API version accompanies every request to the Claude API. For the beta Anthropic Rust SDK release that requires Rust 1.94.1 or later and is installed as the `anthropic` crate, the API version sent is `2026-10-21`. That value belongs to this version of the SDK. It is separate from the crate's own version number, which follows SemVer as Cargo defines it.